**Requirement specifiers for `anthropic` 1.x**

The `anthropic` requirement for version 1.x of the Claude API's Python SDK is written in whichever style the dependency file already uses:

```
anthropic>=1,<2
anthropic~=1.0
anthropic==<latest 1.x>
```

The first line is a range, the second a compatible-release specifier (Poetry's form is `^1.0`), and the third an exact pin, where the placeholder stands for the newest published 1.x version. After the edit, the lockfile is regenerated with the project's own tool: `uv lock`, `poetry lock`, `pip-compile` or `pipenv lock`.